**What requires the EFS terms and what doesn't**

The terms for Enterprise Frontier Safeguards (EFS, in beta) are a prerequisite for two things on Claude Platform: EFS itself and Enterprise Data Controls. They aren't a prerequisite for the data retention exemption, which lets an organization that already has Legacy zero data retention (Legacy ZDR) use supported Covered Models, the models that require data retention, under Legacy ZDR. An approved company's eligible organizations marked **Internal use** receive that exemption whether the company accepts the terms or declines them.